A developer collecting the IDs of everything attached to a Managed Agents session has to allow for one exception, because entries whose `type` is `memory_store` come without an `id`. The guard `if ($entry->type === 'memory_store') continue;` passes over them before `$entry->id` is read. The entries themselves come from the `->data` array returned by `$client->beta->sessions->resources->list()`, a beta method of the Claude PHP SDK that takes the session ID.

```php
$ids = [];
$listed = $client->beta->sessions->resources->list($session->id);
foreach ($listed->data as $entry) {
    if ($entry->type === 'memory_store') continue;
    $ids[] = $entry->id;
}
```